**Q: How is Jentic supposed to differ from other Claude connectors?**

According to Jentic's listing in the Claude marketplace, the difference is scope. A connector is an add-on that links Claude to an outside service, and the listing draws the contrast this way: "Every other connector adds a single integration. This one adds the ability to find thousands." That comparison is the listing's own claim. The thousands in question are APIs: Jentic lets users search more than 10,000 of them from inside Claude by describing in plain language what they are building, and it returns those that fit.